**Q: My always-on agent has piles of notes about the user and several ongoing tasks. Surely it should load all those files every time it wakes?**

No. Anthropic's "Building always-on agents" guide recommends loading an index instead. User notes record what the agent has learned about the user, such as role, preferences, or corrections. They can start as one file and move to several small files as they grow. Task progress is kept as one file per ongoing task, covering what's done and what's left, so a new run (one period of work) can pick up where the previous one stopped. For progress files, and for notes once they are split, only an index loads at the start of each run. The agent pulls in individual files when it needs details.